Claude Marketplace purchases are open to every Anthropic customer, right?

No. Buying partner products through Claude Marketplace is in limited preview, and it depends on eligibility. An organization can find out whether it qualifies in either of two ways: it can select "Request to buy", or it can contact its Anthropic account team. If the organization turns out to be eligible, its purchases count toward a portion of its Anthropic commitment. Marketplace purchases are meant for eligible organizations that have such a commitment, and they apply to eligible agents and products from participating partners.